**Q: Our product manager doesn't write code but wants to try out screen designs with Claude. Is the Claude API the only route?**

It isn't. For frontend design work outside the Claude API, there is Claude Design. It provides a canvas and design tools, and Claude generates designs there and iterates on them interactively. A getting-started article is at https://support.claude.com/en/articles/14604416-get-started-with-claude-design.

The choice follows where the work happens. If your own application calls the Claude API to produce front ends, for instance with Claude Opus 4.6, you steer the look through design guidance in the system prompt. If a person wants to explore and refine a design with Claude on a canvas, without going through the API, Claude Design is the product that fits.